Connector terms act as a gate under the unified HIPAA configuration on Claude Enterprise plans. For each connector managed in organization settings, an Owner must accept the terms before members can use it. Acceptance only makes the connector usable. It doesn't add coverage under the Business Associate Agreement (BAA), so protected health information (PHI) must still stay out of that connector.